**January 1, 2027 and the MCP Inspector**

January 1, 2027 is an end-of-life date for users of an older MCP Inspector release. Up to that day, security fixes are the only changes the older line gets. The date applies to Inspector 1.x. Anyone still on 1.x who reads the Inspector's threat model should keep in mind that it was written about v2.